**Briefing: tools and permissions in the Zoho Desk MCP connector**

**What it is.** The Zoho Desk MCP Server is a connector through which AI assistants can reach customer support data and manage it by means of natural language. It appears on the Claude marketplace under the name Zoho Desk, at claude.com/marketplace/plugins/zohodesk, with an option labeled "Add to Claude".

**What it can change.** According to its marketplace listing, the connector can do four things to support tickets and related records: create them, update them, assign them, and manage them. These abilities come with a condition, which is that the connector has the required permissions. Assigning a ticket depends on those permissions just as creating or updating one does.

**Which tools it provides.** The listing names four tools. ZohoMCP_executeTool comes first, followed by ZohoMCP_getFeatures, ZohoMCP_getSchema, and ZohoMCP_listTools. All four share the ZohoMCP_ prefix, and two of them continue with "get". The listing gives the tools by name only, without a description of each.

**How the two lists relate.** The four permission-dependent actions (create, update, assign, manage) and the four tools should be kept apart. No tool name contains any of those action words, and the listing does not pair an action with a tool. It presents the actions as abilities of the Zoho Desk MCP connector as a whole.